`query` from `@anthropic-ai/claude-agent-sdk` is the TypeScript Claude Agent SDK function used to request structured output, meaning validated JSON that matches a schema. It takes an object with a `prompt` and `options`. Setting `options.outputFormat` to `{ type: "json_schema", schema: schema }` supplies the JSON Schema, and the messages it yields are read with `for await`.

```typescript
import { query } from "@anthropic-ai/claude-agent-sdk";

const schema = {
  type: "object",
  properties: { company_name: { type: "string" } },
  required: ["company_name"]
};

try {
  for await (const message of query({
    prompt: "Research Anthropic and provide key company information",
    options: { outputFormat: { type: "json_schema", schema: schema } }
  })) {
    if (message.type === "result" && message.subtype === "success" && !message.is_error && message.structured_output) {
      console.log(message.structured_output);
    }
  }
} catch (error) {
  console.error(`Session ended with an error: ${error}`);
}
```